**One customer, up to five agents**

Five agents and one customer is the most a single Zoom Cobrowse SDK session can hold, according to the Zoom plugin's `zoom-cobrowse-sdk` skill in the anthropics/knowledge-work-plugins repository. Going past five agents produces error 1013, named `SESSION_AGENT_COUNT_LIMIT`. A second customer in the same session exceeds the customer cap and produces error 1012, named `SESSION_CUSTOMER_COUNT_LIMIT`. The customer is the side sharing a web page, and agents are the side viewing it.